**Claude Code startup requirements on Linux**

Claude Code on Linux had its startup needs changed in version 2.1.339 (December 7, 2026). The release listed three conditions under which it may fail to start:

- with `vm.overcommit_memory=2`
- at some `ulimit -d` values under 7 GB
- as x64 under Rosetta with its cache on

The warning was that startup may fail, so none of the three was described as a certain failure.